**How do I write a test that proves my app would notice a broken thinking prefix on the Claude API?**

Break it deliberately and watch the test catch it. The prefix check rejects a thinking block when content before it has changed. Through your own code, run a session against a model with preserved thinking, such as `claude-opus-5-6`. On each request, send the beta header `thinking-binding-controls-2026-08-01` and set `thinking.block_binding.prefix_mismatch_behavior` to `"drop_block"`, which makes the response list every invalid block instead of stopping at the first.

Then introduce a change, for instance a `system` prompt on the third request only. The response's `input_transformations` array should list the thinking blocks that sit after the change. An empty list means you should confirm that the history holds a thinking block at all.